**Which workspace do EFS onboarding calls need a credential for?**

*I'm building the customer onboarding flow for our platform, which will offer Enterprise Frontier Safeguards. Do I need a credential from each customer's own workspace before I can onboard them?*

No. When you offer Enterprise Frontier Safeguards (EFS) to your customers, the onboarding calls are the user profile calls and the eligibility list calls that onboard a customer. They accept a credential for any workspace, provided that the workspace belongs to the organization that carries your customers' traffic. For these calls, the organization is what you need to check.

Messages API requests behave differently. Each one goes through the workspace that its credential acts on, so you have to choose that workspace deliberately.